A newly licensed advisor is about to lead a client review alone for the first time and has no sense of how to pace it. He fears spending the whole meeting on markets and running out of time for next steps.

The `/pre-meeting` skill in Anthropic's Claude for Financial Advisors plugin produces a prep document whose template proposes an agenda for a 30–45 minute meeting, in six items:

1. Welcome & life updates — 5 min
2. Markets in plain English — 5 min
3. Your portfolio: performance & positioning — 10 min
4. Planning opportunities — 10 min
5. Open discussion items — 5 min
6. Action items & next meeting — 5 min

Markets get five minutes, while the portfolio and planning discussions get ten each. The listed times add up to 40 minutes, and the last five are reserved for action items and the next meeting.